A few real decisions scattered among many ordinary turns is a common shape for a coding agent's run. The work is serial and hard only in spots, so a smaller Claude model can drive it and call on a frontier model when it needs a plan or a correction. The more often the smaller model gets stuck, the more is spent on the frontier model. On the Claude Platform this arrangement is called the advisor strategy, and the smaller model is the executor.